**Q: When Claude needs me to pick something during a QuickDesign job, like resolution or which model to use, how is it supposed to ask?**

With the `AskUserQuestion` tool, which presents a structured list of options, instead of a question written in free-form prose. The `quickdesign` skill applies this to what it calls choice gates: the model picker, transition style, resolution, and the decision to approve, regenerate or cancel a Nano Banana image edit. Claude is told to place its own recommendation first in the option list and to mark that option with `(Recommended)`. After a Banana edit, for instance, you would get approve, regenerate and cancel as options, with whichever one Claude recommends at the top.